"Where is the part about tokens?" asks the IT lead at a museum. Colleagues use Claude to query the collections catalog through a connection built during an early trial, and the settings page looks emptier than upgrade instructions led him to expect. There is no notice at the top either.

This is an MCP tunnel in Claude Enterprise. When its page in **Organization settings > Tunnels** has no **Connect tokens** section and no banner, the tunnel is on the research preview, and the organization doesn't have access to MCP tunnels. Research preview access doesn't carry over.

His next move is to ask the Anthropic account team for access to MCP tunnels and then check the tunnel's page again. What appears afterward tells him which migration path applies. The research preview tunnel in claude.ai keeps working in the meantime.